**Customer-owned storage on Google Cloud Storage: the shape of the setup**

A workspace that uses Enterprise Frontier Safeguards (EFS), a beta feature, can keep its Sealed Safety Data in a Cloud Storage bucket inside the customer's own Google Cloud account. This arrangement is called customer-owned storage. The name describes where the data sits, not who can open it. Your team can't read Sealed Safety Data, even though the bucket belongs to you.

The work falls into three parts, done in order. The first is a check of your Google Cloud organization policies. The second creates the bucket and tests it. The third puts the bucket to use in a workspace. If the first part shows that a policy has to change, the person who changes it needs `roles/orgpolicy.policyAdmin` on the Google Cloud organization. Project Owner doesn't include that role, so even the owner of the project may have to request it.

Terraform creates the bucket whichever interface you choose. In the Claude Console, you create the bucket with Terraform and then connect it in the Console. With the Admin API, the creation step sits between two API steps: you register the bucket with the Admin API, create it with a Terraform file obtained from the Claude Console, and activate it with the Admin API. A scripted setup therefore still includes a visit to the Console.

Two tools belong on the machine that does the work: Terraform 1.9 or later and the Google Cloud CLI. The project has a condition of its own. It must be one where no automation removes custom roles, grants, or buckets.